Stopping at the first short page is a mistake when collecting the permissions of a Claude Enterprise custom role. The Admin API leaves out rows for features the organization does not have enabled, so a page smaller than `limit` may not be the last one; `has_more` says whether more remain. This applies to `GET /v1/organizations/rbac_roles/{rbac_role_id}/permissions`, which requires `read:members`. Its Python SDK equivalent is:

```python
client.beta.organization.rbac_roles.permissions.list(
    "rbac_role_01CdEfGhIjKlMnOpQrStUv", limit=20
)
```